**One hour to learn a better integration approach**

An engineer at a property management firm has been asked to hook Claude up to several outside services. Her first attempt produced pages of repetitive glue code, and she has a free afternoon to learn a cleaner way.

The Claude Academy course "Introduction to Model Context Protocol" is aimed at engineers who want to integrate Claude with external tools and services without writing lots of boilerplate integration code. It takes 1 hour and includes 1 quiz.

The course teaches building Model Context Protocol (MCP) servers and clients from scratch with the Python SDK, covering tools, resources and prompts. It has three parts: Introduction (2 lessons), Hands-on with MCP servers (2 lessons) and Connecting with MCP clients (5 lessons). She needs basic Python, an understanding of async/await patterns, familiarity with API concepts and, for later lessons, an Anthropic API key.